On a hobbyist's laptop, another program already occupies 8080, and she wonders whether her new Zoom chat app will collide with it. Her code comes from the Rivet getting-started pattern in the Zoom plugin of Anthropic's knowledge-work-plugins repository, which sets the port of the Zoom Rivet `TeamChatClient` with one line in the constructor options:

```javascript
port: Number(process.env.RIVET_PORT || 8080),
```

When the environment variable `RIVET_PORT` is not set, the expression falls back to 8080 and the client listens there. When it is set, its value is used instead, converted from a string by `Number(...)`. She does not need to edit the code; she sets `RIVET_PORT` to a free port before starting the app.